**SSH host versions for Claude Desktop v19.28495.1**

Claude Desktop v19.28495.1, released on 2026-12-15, bundled Claude Code 2.1.347 and changed what remote hosts needed for SSH sessions in Code. Each SSH host needed Claude Code 2.1.347 and the SSH helper version that begins with 1934eedc486e. Administrators who install these programs on SSH hosts themselves, or who serve them from their own mirror, had to add both before computers updated. Until they did, updated computers might not start SSH sessions on those hosts or reach them.